When a business trip shifts, a traveler may need to move a flight, rebook it, stay one more night at the hotel, or cancel. A plugin in the Claude marketplace says each of these can be done simply by asking in the chat, with a request such as "Otto, extend my Chicago hotel one more night". That plugin is Otto Travel.